**Holding the key in your own key service**

An architecture firm's developer builds a bid-writing assistant on Claude. The firm already keeps its encryption keys in a key management service, and he wants the assistant's data encrypted under one of them. He hasn't decided whether the firm will run its own bucket, and he worries that this blocks the key question.

A customer-managed key on Claude Platform encrypts an organization's data using a key held in the organization's own key management service. It works with either storage choice. With Enterprise Frontier Safeguards (EFS), the beta Zero Data Retention offering that writes to a customer-owned bucket, using your own key is the recommended option over an Anthropic-managed key. On Anthropic-managed storage, the customer-managed key comes through Enterprise Data Controls. Accepting the EFS and Enterprise Data Controls terms gives the firm both.